**Our alert fires whenever a session's spend exceeds its configured limit, and it goes off on nearly every budget pause. Bad alert or real problem?**

The alert is too strict. On a Claude Managed Agents (beta) session paused at `budget_reached`, `usage.list_cost` is expected to read at or a fraction past `max_list_cost`. The request that crossed the cap was admitted while the session was still under it, and it ran to completion before the pause. A 50-cent cap (`"50"`) can end with a `list_cost` of `"53"`.

Both numbers live on the session object. `budget` holds the cap, and `usage` holds the tracked spend, with `usage.list_cost` as the consumed cost at public list rates. C# and Go name them `Budget` and `Usage`. Give your alert threshold some margin for that final request.